**Separating model switches from history edits**

Two checks share one Claude API response on models with preserved thinking, such as Claude Fable 5.1. One asks whether the history before a thinking block is unchanged, and its failures, `prefix_binding_mismatch` entries, measure history edits. The other asks whether the current model can read the block at all. After a switch to a model that cannot, the reasoning is lost, yet the result is expected, is not billed, signals no harness bug, and has not produced a 400 in any test so far. Such losses get their own tally and are reported as `model_binding_mismatch` entries.